Console Admin API keys (`sk-ant-admin01-...`) from the Admin keys page in the Claude Console cannot hold `read:compliance_user_data`. As a result, the Claude Compliance API answers them with a 403 `permission_error` on user data endpoints such as chats, files and projects. If the request was meant only for the Activity Feed, direct the key to `GET /v1/compliance/activities`. A key created while the Compliance API was not enabled lacks the scope for that feed as well.